**Trailing slash on the v1.0 Entra issuer: keep it or trim it when registering with Anthropic?**

Keep it. A federation issuer's `issuer_url` has to match the Microsoft Entra token's `iss` claim exactly, and v1.0 tokens carry `https://sts.windows.net/<TENANT_ID>/` with the slash. For v2.0 tokens the value is `https://login.microsoftonline.com/<TENANT_ID>/v2.0`. Decode a real token and copy `iss` from it, since a mismatch makes the exchange for a Claude API access token fail.

The signing keys need no special handling. The two URLs share the same JWKS (the published key set), so discovery mode works with either. The relevant fields of a v1.0 issuer look like this:

```json
{
  "issuer_url": "https://sts.windows.net/<TENANT_ID>/",
  "jwks": { "type": "discovery" }
}
```